Someone building with Claude on Google Cloud's Vertex AI can follow one path that begins with API access, moves on to evaluating prompts and then to prompt engineering techniques, and continues with tool use and Retrieval Augmented Generation. The path finishes with Claude's features, the Model Context Protocol (MCP), and agents and workflows. These eight subjects make up the eight topic modules of "Claude on Google Cloud", a course on Claude Academy.